How does a copywriting or mockup app keep its outputs from sounding and looking the same after moving to Claude Sonnet 5 on the Claude API? Setting `temperature` is no longer possible, since the request fails with a 400 error. For the copy, the app writes its wishes about tone and variety into the system prompt. For the mockups, where each run should head in a meaningfully different direction, the recommended method is having the model propose options before it builds.